**When Claude routes tickets, how do I tell it which categories exist? And what about a ticket that touches two of them?**

Spell out the valid categories, called intents, in the prompt you send to the Claude API. Wrap the list in `<intents>` tags, then state that only one label may apply:

```
The valid intents are:
<intents>
<intent>Support, Feedback, Complaint</intent>
<intent>Order Tracking</intent>
<intent>Refund/Exchange</intent>
</intents>

A request may have ONLY ONE applicable intent. Only include the intent that is most applicable to the request.
```

That list holds three intents; `Support, Feedback, Complaint` is a single label. For a ticket that overlaps two categories, the last instruction asks Claude to return whichever one applies most.